How often a campaign should publish differs by channel. Each social platform calls for 3-7 weekly posts, with the number varying by platform, and a blog calls for 1-4, as team size and goals allow. Most audiences suit a newsletter emailed weekly or bi-weekly, and resources decide whether webinars happen monthly or quarterly. Paid activity stays on throughout the campaign window, its creative refreshed every 2-4 weeks. These frequencies make up the Content Cadence Guidelines of campaign-plan, a skill in Anthropic's marketing plugin.